Silence in a Slack thread after Claude says "On it" can simply be the work happening. In one example, Claude acknowledged a request at 9:02 and delivered the status summary at 9:08. The size of the ask decides what appears. A question or one-off request is answered directly, and a longer task is tracked step by step. For those longer tasks, Claude Tag shows progress through the working indicator at the bottom of the thread and a checklist.